**Q: Our Zoom Phone app already lists one user's voicemails with `phone:read:list_voicemails`. I assume that same plain scope covers pulling voicemails for the whole account?**

It doesn't, going by the granular scopes reference in the Zoom plugin, a partner-built Claude plugin in Anthropic's knowledge-work-plugins repository. That file maps Zoom API endpoints to OAuth scopes, and it treats the two endpoints differently. "Get user's voicemails" accepts `phone:read:list_voicemails`, `phone:read:list_voicemails:admin` or `phone:read:list_voicemails:master`. "Get account voicemails" lists only `phone:read:list_voicemails:admin` and `phone:read:list_voicemails:master`; no unsuffixed scope appears for it. The base name is shared, but the account-level call is listed only with a suffixed form, so the plain scope your app holds is not among those given for it.